While prototyping support automation for a bicycle rental service, a Python developer has been pasting each rider's message into the prompt by hand. Production needs one reusable piece of code that accepts any message.

The pattern for ticket routing with the Claude API is a function named `classify_support_request` that takes `ticket_contents` and builds the prompt as a Python f-string called `classification_prompt`. The ticket text is inserted between `<request>` XML tags. In shortened form:

```python
def classify_support_request(ticket_contents):
    classification_prompt = f"""You will be acting as a customer support ticket classification system.

        Here is the customer support request you need to classify:

        <request>{ticket_contents}</request>
        """
```

On each call, the f-string replaces `{ticket_contents}` with that rider's message, while the wording around it stays the same. The full prompt goes on to list the valid intent labels, describe the output format and show a few examples, all inside the same string.